Back pay for overtime and meal/rest premiums, employer-side payroll tax left unpaid, denied benefits eligibility, back-exposure for unemployment and workers' comp, state penalties such as California's PAGA, IRS § 530 relief analysis, and, where a strict-test jurisdiction meets ongoing work, the exposure of one more day: these are remediation issues raised by classifying a worker who has already started. They are the grounds on which worker-classification, a skill in the employment-legal plugin of Anthropic's claude-for-legal repository, treats that task as liability assessment rather than planning.